`response_placeholder` is the slot where Claude's answer appears in the Python Streamlit app of Anthropic's customer support example. After `st.chat_input` returns a customer message and the app echoes it, `st.empty()` creates the placeholder inside the assistant chat message and the "Eva is thinking..." spinner. The `chatbot` object, a `ChatBot` instance, produces the full reply through `process_user_input`, and the placeholder renders it as Markdown.

```python
if user_msg := st.chat_input("Type your message here..."):
    st.chat_message("user").markdown(user_msg)

    with st.chat_message("assistant"):
        with st.spinner("Eva is thinking..."):
            response_placeholder = st.empty()
            full_response = chatbot.process_user_input(user_msg)
            response_placeholder.markdown(full_response)
```